**Running an agent behind a network that accepts no inbound traffic**

A manufacturer wants an agent that inspects machine readings stored on a server inside its plant. The server can call out to the internet over HTTPS, but it has no public address, and the developer would rather avoid setting one up.

An always-on worker for Claude Managed Agents self-hosted sandboxes (beta) suits this network. A worker is the process on your own host that claims sessions. In the always-on pattern it is long-running, and it polls the work queue continuously.

All of its requests are outbound HTTPS. The developer doesn't expose an endpoint to Anthropic, so the plant server needs no inbound route for this purpose. The alternative, a webhook-triggered worker, would require an endpoint that Anthropic can reach.

He can run the always-on worker with the `ant` CLI or with the Python, TypeScript, or Go SDK, because all of them support continuous polling.